**Launch checklist for a product built on the Claude Files API**

**File IDs come only from trusted code.** A file is scoped to the workspace where it was uploaded, and every request in that workspace can reference it. Confirm that no endpoint takes a `file_id` from an untrusted source and forwards it to the API. Files that must stay separate belong in their own workspace, accessed only with keys scoped to it.

**The SDK calls use the stable namespace.** An integration that is moving off the `files-api-2025-04-14` beta drops `anthropic-beta: files-api-2025-04-14` and changes its calls:

| SDK | Replace | With |
| --- | --- | --- |
| Python, TypeScript, Ruby | `client.beta.files` | `client.files` |
| C#, Go | `client.Beta.Files` | `client.Files` |
| Java, Rust | `client.beta().files()` | `client.files()` |
| PHP | `$client->beta->files` | `$client->files` |

Leaving the beta namespace in place is enough only on SDK releases that stopped sending the header, because older ones attach it even with no beta names passed. Finish by swapping `after_id`/`before_id` loops for `page`/`next_page` or the SDK's auto-pagination helpers, and by reading `expires_at`.

**Cloud logs are on, if you want a record of requests.** Enable AWS CloudTrail data events on Claude Platform on AWS, or Data Access logs in Cloud Audit Logs on Claude Models on Google Cloud (Anthropic managed). Because the Google Cloud logs can miss actions taken in the Claude Console, cover those by turning on the Compliance API and using its Activity Feed.

**The team knows what generated media contains.** On the Claude API, downloads of supported images, video and audio that Claude made with the code execution tool, skill-created files among them, come with signed C2PA Content Credentials.